On the night a museum opened its new exhibit, the audio guide team learned that Claude API usage comes with ceilings. Their app writes short descriptions of each artwork for visitors, and the lead developer had pictured unlimited calls for as long as the bill got paid.

The Claude API applies two kinds of limit. Rate limits cap how many requests and tokens an organization can send each minute. Spend limits cap the monthly cost of API usage. Both are enforced for the same two reasons: preventing misuse of the API and managing capacity.

For the museum app, this means planning for two separate constraints. A crowded evening tests the per-minute rate limits, while a long, popular exhibit season tests the monthly spend limit. The team can see both values in the Claude Console before the next opening.